The `k12-lesson-plan-creation` skill in Anthropic's anthropics/k12-teacher-skills repository triggers in two ways. Explicit requests count: a lesson plan, a mini-lesson, a unit plan or a daily plan. Implicit teacher intent counts too, as in "need to teach photosynthesis tomorrow" or "I'm teaching long division to 5th graders." The skill's description names its core signal as "teacher needs new instructional content created."